**I need a starting list of grounds for removing someone from a trial. What examples does the NIH/FDA template in Anthropic's clinical-trial-protocol skill offer?**

The example text for Section 7.2 gives six reasons an investigator may discontinue or withdraw a participant, to be customized as needed:

- Pregnancy
- Significant non-compliance with the study intervention
- An adverse event, laboratory abnormality, or other medical condition or situation that makes continued participation not in the participant's best interest
- Disease progression that requires discontinuing the study intervention
- Meeting an exclusion criterion, newly developed or not previously recognized, that precludes further participation
- Being unable to receive the study intervention for a specified number of days or weeks